**Q: We don't use any payroll software for time. It's honestly a whiteboard in the shop that I photograph on Fridays. Can payroll-prep work with that?**

Yes. Spreadsheet upload is the fallback path in the payroll-prep skill of Anthropic's Small Business plugin, and the skill calls it common, since small crews run on paper, a shared sheet or a photo of a whiteboard. Claude is told to accept any reasonable layout and map it to the expected columns, whatever they are named: employee name or ID; date; time in and time out; break minutes, or a flag that breaks are already deducted; hours, if the sheet is already totaled; job, class or cost code, if tracked; and pay type, which is regular, PTO, holiday or unpaid.